Last quarter someone at Adaeze's logistics company gave a dispatcher a monthly spending cap outside Terraform. Adaeze is now moving that setting into code and asks whether she will end up with two caps, and what a later teardown would do.

She won't get a duplicate. An Anthropic organization has one spend limit per scope and period, where the scope is what the limit applies to and the period is the window it resets over. If a limit already exists for the same `scope` and `period`, applying an `anthropic_beta_spend_limit` resource from the Anthropic Terraform provider (public beta) takes that limit over and sets its `amount` to the configured value.

The takeover has a consequence for teardown. Destroying the resource deletes the limit, including one that existed before Terraform managed it. Adaeze should check the `amount` in her file before applying, since it overwrites the existing figure.